A technical lead at a small streaming company spends her mornings switching between several screens: one for the video player, one for playback quality data, one for encoding and one for ad results. Her team already runs all of this on Bitmovin, and she would rather ask about it from a single chat window.

The Bitmovin connector is made for that case. It is listed in the Claude marketplace at claude.com/marketplace/plugins/bitmovin-connector, and it connects the Bitmovin platform to Claude. The listing describes its purpose as a way to "access player, observability, encoding, ads and more in one place." To set it up, she opens that marketplace page and uses the "Add to Claude" link, which opens in a new tab.